**Keeping a big file from flooding the Claude Code context**

To stop one oversized file or tool output from refilling the context, limit how much of it reaches the main conversation. In Claude Code, request a specific line range or function instead of the whole file, or move that work to a subagent so it happens in its own context window. A focused compaction, for example `/compact keep only the plan and the diff`, drops the large output, and `/clear` suits cases where the earlier conversation is no longer needed. These are recovery steps for the `Autocompact is thrashing` error.